**Q: Am I right that Descrybe lets Claude check how a case has been treated and see which cases cite it?**

Yes, both are listed capabilities. The Descrybe Legal Engine listing in the Claude marketplace says that the Descrybe Connector can check case treatment status and find citing cases. Its tools include `check_case_status` and `find_cases_that_cite`. These two sit within the connector's larger set of legal research tools for U.S. primary law, which also lets Claude search for cases, find them from citations or messy references, and retrieve their summaries, PDFs and focused opinion passages.